After testing prompts in Claude on the web, a startup engineer saw that an occasional flagged question still got an answer, labeled with a different model. He moved the same prompts into his backend, which calls Claude Fable 5 through the Claude API, and now flagged requests are no longer answered by a second model.

The two environments have different defaults. In the Claude apps, automatic model switching is on by default: a request blocked by Fable safeguards can be re-run on another Claude model. On the Claude API, automatic switching for Claude Fable 5.2, Fable 5.1, and Fable 5 is not active by default. Without it, a blocked request returns a 200 response with a stop reason. To get fallback behavior in his backend, he has to opt into fallbacks and configure them, following the developer documentation.